**We assemble the `messages` array ourselves. How do we find history edits that will break on Claude Fable 5.2 before we migrate?**

Run a test session that reports them. Claude Fable 5.2 applies a prefix check to each request. The check fails if you change `system`, `tools`, or earlier messages mid-conversation and then send thinking blocks back, and by default the result is a 400 error.

For the test:

1. Send `thinking-binding-controls-2026-08-01` in the `anthropic-beta` header.
2. Set `thinking.block_binding.prefix_mismatch_behavior` to `"drop_block"`.
3. Log `input_transformations`.
4. Fix every `prefix_binding_mismatch` entry.

You can run this against the model you use now, Claude Fable 5.1 or Claude Opus 5.5. If you use the MCP connector without pinning a server's tool list, test `claude-fable-5-2` too.